A proposal to change how the Model Context Protocol (MCP) project is governed faces a higher bar than the ordinary review vote. Its proposal requirements, comment period, and approval requirements are stricter, and they come from SEP-2085. The release cycle process accepted on 2026-10-14 as SEP-3398 says those stricter rules apply to governance amendments, and it keeps existing Lead Maintainer authority as it was.